One email address receives the setup link and gets Anthropic's setup and service notices. If HIPAA readiness is enabled, the same address is also recorded with the acceptance of the Business Associate Agreement (BAA). In Claude Models on Google Cloud (Anthropic managed), the Claude API reached through a Google Cloud project, this is the contact email address. You enter it in the Anthropic setup flow, which starts from the **Activate** button on the Google Cloud console's Claude page.